A garden-planning app's launch checklist has a line reading "confirm Claude login works," and the engineer assigned to it wants concrete pass conditions. The backend gets its identity from SPIRE and reaches the Claude API through Workload Identity Federation.

The check has two parts. First, decode a JWT-SVID, the signed token SPIRE issues to the workload, and inspect three claims:

- `iss` equals the OIDC Discovery Provider URL registered with Anthropic as the federation issuer, such as `https://oidc-discovery.prod.example.com`.
- `sub` is the workload's SPIFFE ID, a URI shaped like `spiffe://<trust-domain>/<path>`.
- `aud` contains `https://api.anthropic.com`.

Second, run the token exchange by making a request with the federated SDK client. When the exchange succeeds, it returns an `access_token` that begins with `sk-ant-oat01-`. In SPIRE, the `iss` value comes from the server's `jwt_issuer` setting.